The overview page in the `launch-your-agent` skill serves as the closing interface of the build. The skill runs in Claude Code and helps a technical founder launch an agent on Claude Managed Agents. CLAUDE.md in the anthropics/launch-your-agent repository states that, at the end, the page is reopened in the browser and shows four things: the run log, the verdicts, the schedule and links to the Console.